**Q: Our existing profile has `coworkVmIpv6Enabled`, but a colleague says the key is `workspaceVmIpv6Enabled`. Will ours break when Claude Desktop on 3P updates?**

You are both describing the same setting, the one that gives the workspace VM an IPv6 address on macOS and Windows so that Claude's tools can reach IPv6-only hosts. Before Claude Desktop 19.28495.0 its name is `coworkVmIpv6Enabled`. The current name is `workspaceVmIpv6Enabled`. Later versions read both names, so your profile keeps working after an update. For devices still on a release before 19.28495.0, `coworkVmIpv6Enabled` is the name to use, and the newer versions in the same fleet read it too.